A piano teacher's scheduling tool uses Claude Opus 5 to untangle lesson conflicts. The developer raised effort to `max` while thinking was still off, and the Claude API returned a 400 error of this form:

```text
output_config.effort '{level}' is not supported when thinking is disabled on this model. Use effort 'high' or below, or enable thinking.
```

Lowering effort to `high` is clear enough, but which setting does "enable thinking" refer to? In Claude API errors about turning off thinking, that phrase means adaptive thinking. A request gets it in either of two ways: it leaves out the `thinking` parameter, or it sends the type explicitly.

```json
{
  "thinking": {"type": "adaptive"}
}
```

The developer wants to keep the higher effort level for hard scheduling cases, so the tool drops its off setting and uses adaptive thinking.